Two beta headers on one request are one too many when the request manages cross-session memory for Claude Managed Agents. If a call that creates, lists or archives a store carries `managed-agents-2026-04-01` together with the memory header, the API answers with a 400. The fix is to remove the Managed Agents header from those calls. What should remain is `agent-memory-2026-07-22`, the header of the memory stores public beta, which the SDK already supplies for all methods under `client.beta.memory_stores.*` without any code from the developer.